Adding an `https://` route to `mcp-proxy`, the proxy of the Claude Enterprise MCP tunnel stack, takes a trust setting as well, because the defaults supply none. For trust in public certificate authorities (CAs), or in a CA that was added to the image, change `upstream.tls.include_system_cas` from its default `false` to `true`. To verify the route against your own CA bundle, mount the bundle in the proxy's container and put its path in `upstream.tls.ca_file`, which is unset by default.